Analysts using a spreadsheet assistant built on Claude Fable 5 say the answers are right but the wait breaks their flow. The developer fears that a quicker setting would make the product worse than the older model it replaced.

Effort, sent as `output_config.effort` in the Messages API, is the primary control on Claude Fable 5 for balancing intelligence, latency and cost. A task that finishes but takes longer than needed is a reason to reduce it, as is wanting a faster, more interactive style. Lower settings on Claude Fable 5 still perform well, often beating what prior models achieved at `xhigh`.

Most tasks should start at the default, `high`. Routine spreadsheet work can drop to `medium` or `low`, while `xhigh` is for the most capability-sensitive workloads. Requests at `high` and `xhigh` need a large `max_tokens`, the hard limit on thinking plus response text.